A training coordinator at an architecture firm, Hannah has been asked to open next week's staff meeting with something short that shows colleagues how AI can help with the project write-ups they draft in Word. She has about ten minutes on the agenda and no time to record her own demonstration.

Claude Academy offers a video tutorial that suits the slot. It is titled "Claude for Word: Turn a draft into a finished document with Claude" and runs 7 minutes. It covers Claude for Word, which works with the user directly in their document, and it shows how to take a rough draft and turn it into a polished, finished document without leaving Word. Hannah can play it from academy.claude.com/tutorials/claude-for-word-turn-a-draft-into-a-finished-document and still have roughly three minutes left for questions.